An engineering manager wants to stop interns from setting up coding jobs that run unattended each night or fire on a webhook. Her company is on a Claude Enterprise plan and the interns' role is set to "Custom," so custom roles govern their features.

The capability to turn off is Scheduled tasks, formerly called Routines. It lets members create scheduled and webhook-triggered routines that run Claude Code autonomously in the cloud. It sits under Remote sessions on the role's Capabilities tab in Organization settings > Roles, and it must be off in all the interns' roles, since any one role granting it is enough.

The effect reaches beyond Claude Code. Turning it off also turns off scheduled tasks for Cowork in the cloud and scheduled routines in the new unified Claude experience, which combines chat and Cowork.